**A scorecard for the quarterly review**

A security manager at a hospitality group has to report how well the company controls the AI tool connectors that staff install on laptops. Her draft says "in progress", and she wants statements that can be marked true or false.

The connectors are local Model Context Protocol (MCP) servers, and the MCP local server security checklist for a fleet has five items:

1. An allowlist of approved servers is maintained, with published acceptance criteria.
2. MCP client configurations on managed machines are inventoried continuously.
3. A default isolation posture for local servers is documented.
4. Audit logs of MCP activity on managed machines are kept.
5. A specific server's egress (outbound traffic) can be blocked and its credentials rotated across the fleet.

These are the organization's own controls, because MCP cannot inventory, patch or contain processes on machines it does not manage.